**Q: We nearly always have open questions out to the customer. A colleague told me Claude for Manufacturing gives a bid/no-bid straight away without holding for the replies. Is that true?**

Your colleague is correct. The customer-inquiry-intake skill in Anthropic's Claude for Manufacturing plugin scores bid/no-bid immediately on what is known and never waits for the customer's answers. Most RFQs arrive with at least one gap, so a recommendation that blocked on answers would stall on nearly all of them. While questions remain open, the recommendation is marked provisional and names the specific unanswered questions that would change it, for example "if the material is 4140 rather than 4130 this becomes a no-bid." That tells the estimator which answer to chase.